**A Claude Code plugin for JVM-only Kotlin Gradle projects**

A Kotlin project that uses Gradle and is JVM-only matches the setup that one Claude Code language server plugin is optimized for. Developers with that kind of project who want completion, diagnostics and refactoring for their `.kt` and `.kts` files can look in the Claude plugin marketplace for Kotlin LSP, whose listing names "JVM-only Kotlin Gradle projects" as its optimized target.